An independent researcher paying for API usage notices that two of six parallel helpers on her geometry problem never finished. She wants to know whether all six will be repeated and whether the half-written work is wasted.

Under `/math-proof:siege`, from the math-proof plugin for Claude Code, only the unfinished ones run again. Each query of the wave that is not answered gets a fresh worker, once, and these are launched in one message. Nothing is launched for answered queries. If a query's status is "partial", the new worker's prompt carries an extra paragraph pointing to `DIR/{Q}.partial.md`, telling it to use whatever it can check itself and to "trust none of it as established". When the new workers have all returned, the bookkeeping script's `answers` command runs again on all the wave's stems, and answered queries are unaffected.